**Q: I'm new to this. Zoom sent my endpoint something called a plainToken and I have no idea what it wants back. What do I return?**

That is CRC, the Challenge-Response Check with which Zoom validates a webhook URL. The webhook server example in the Zoom plugin (in `partner-built` of anthropics/knowledge-work-plugins) reads `plainToken` from `req.body.payload` and hashes it with HMAC-SHA256, keyed by the webhook secret, to get a hex string named `encryptedToken`. It then returns status 200 with JSON that holds both tokens. In this code `WEBHOOK_SECRET_TOKEN` comes from `process.env.ZOOM_WEBHOOK_SECRET`.

```javascript
function handleCRC(req, res) {
  const { plainToken } = req.body.payload;

  const encryptedToken = crypto
    .createHmac('sha256', WEBHOOK_SECRET_TOKEN)
    .update(plainToken)
    .digest('hex');

  res.status(200).json({ plainToken, encryptedToken });
  console.log('CRC validation successful');
}
```